**Running out of allowance before a deadline**

A grant writer named Elias is a day from a submission when Claude tells him he has reached his limit. His workaround has been to stop and wait, which costs him hours he doesn't have. He asks whether the organization can let him carry on.

His nonprofit is on a legacy seat-based Claude Enterprise plan, the kind with Standard and Premium seats, where the flat monthly fee per seat includes usage limits. Usage credits address his problem: they allow team members to continue working after reaching their seat's usage limits. Owners can enable them, so Elias takes the request to an Owner of the organization.

Borrowing a colleague's login is not an option. Each Enterprise seat belongs to one named individual, and users can't use another account to get around their own usage limits.